**Knowledge wiki quickstart for Claude Managed Agents**

The knowledge wiki quickstart is an example for Claude Managed Agents (beta) that works in two phases. It first distills a document corpus, once, into a knowledge wiki. It then answers repeated questions from that wiki at a fraction of the cost. The code is in the `anthropics/claude-quickstarts` GitHub repository under `managed-agents/knowledge-wiki`.